**Paths and globs under an agent's `tools` in `ant apply`**

Under `tools`, a path or glob names YAML or JSON files instead of resources. `ant apply` (`ant` CLI 1.30.0 or later), which creates Claude API resources from files, inserts each file's contents into the list at that position. A file may contain one tool or a list of tools.

```yaml
# frontmatter excerpt of agents/reviewer.md
tools:
  - type: agent_toolset_20260401
  - ./tools/*.json
```

Keep these files in a subdirectory such as `agents/tools/`, since `ant apply` refuses to insert a file that it would also read as an agent.